**When Claude shows me one of those link previews on my iPhone, is it pulling the headline and picture from the website, like a messaging app would?**

No. What you're seeing is a link card, one of the card types that the Claude iPhone and Android apps can answer with, and it loads only the site's icon. It doesn't load the page or the page's image. Claude writes the card's title and text itself, so that wording comes from Claude rather than being fetched from the site. Anthropic's changelog entry "Quiz, translation, and link cards on mobile" says this matches how link cards work on the web.